A platform team at a retailer has a `PostToolUse` hook, a script that reads a command's results after it runs, to collect test output from the Code tab of Claude Desktop. Farida, who maintains it, found that slow test suites had stopped showing up.

On third-party (3P) deployments, Claude Desktop v19.39161.1 (2026-12-17) changed Code tab commands where a hook or plugin reads results: a command could move to the background after a minute, and `PostToolUse` hooks then missed its output.

Farida's administrator can set `CLAUDE_CODE_DISABLE_BACKGROUND_TASKS` to `1` under `env` in Claude Code's managed settings, which stops all background work. If it's the first managed setting, `parentSettingsBehavior` also needs to be `"merge"` to keep Desktop's policy. On Windows, if people use WSL sessions, `disableWslSessions` also needs to be `false` in machine policy.